To find gaps between named competitors in AI assistants' answers, one approach is to compare them on the same prompt panel (a shared set of prompts), identify the gaps that evidence supports, and invent no market share. The Claude marketplace plugin AI Visibility - Automations.app includes a skill whose listing describes this work, and its name is ai-visibility-competitor-gap.